# Code review: committing `isolatePeerMachines` to a Claude Code project

**Change under review**, in the shared `.claude/settings.json`:

```json
{
  "isolatePeerMachines": true
}
```

**Author's description:** "Every contributor now has to approve cross-machine messages, with no way around it."

**Comment 1: the effect is right.** With `true`, Claude Code asks for explicit approval before Claude's `SendMessage` reaches one of the user's sessions beyond the current machine, and the prompt shows up in `bypassPermissions` mode too. Because the key is unset by default, those messages skip the approval today. Contributors need Claude Code v2.1.224 or later for the approval to exist.

**Comment 2: "no way around it" overstates things.** The key is allowed in any settings file, but a `true` in the shared project file gives way when one of these sets `false`:

* the `--settings` flag
* a `.claude/settings.local.json` that git doesn't track
* managed settings, apart from the user-writable Windows HKCU registry

A `false` in user settings is not on that list, so it does not cancel the project's `true`.

**Comment 3: the description matches older releases.** Before v2.1.361, a `true` in `.claude/settings.json` applied over any `false`, which may be the behavior the author remembers.

**Comment 4: stronger placements exist.** A `true` in managed settings, `--settings`, `.claude/settings.local.json`, or user settings applies over any `false`. If the goal is a rule that contributors cannot switch off, ask an administrator to deploy it in managed settings.

**Verdict:** approve once the description says that the shared value can be overridden.